Claude's Explore page, announced as a beta on December 9, 2026, lets users find artifacts shared by their coworkers, with dashboards and calculators given as examples. After finding one, a user has two options. The artifact can be used as is, or the user can choose Make your own, which produces a private copy. That copy can then be changed with Claude.